Every time Oren, a legal team's insurance liaison, notifies an insurer of a claim, he rewrites the same awkward paragraph in the standard text. He would like the fix to stick so that his colleagues stop inheriting the problem.

Oren drafts these notices with `/legal-response insurance`, a command in Anthropic's Legal Productivity Plugin that fills configured templates, the reusable response texts kept in the team's local settings. The skill says templates "should be living documents" and tells Claude to suggest updates when the user modifies a templated response. The stated purpose is that the template can be improved over time.

When Oren edits the generated notice, Claude is instructed to propose a matching update to the template. It is a suggestion that he can weigh. The skill's template lifecycle likewise includes a feedback stage that tracks modifications during use to identify improvement opportunities.